A chart that Claude built from Google Sheets or Salesforce data keeps showing the same figures after the underlying numbers change, because charts and diagrams have no automatic refresh, connected app or not. Bringing one up to date takes a request to Claude to pull the latest data. This applies to the visuals in Claude Docs, where Claude can create charts, diagrams, graphs, and timelines inside a doc from connected-app data.